`$block->thinking` holds the text of a thinking block, the content block for Claude's reasoning, in the Anthropic PHP SDK. On Claude Opus 4.7+, Sonnet 5+, Fable 5/5.1/5.2 and Mythos 5/5.1/5.2 it is empty by default, because thinking display defaults to omitted. Summarized thinking text is an opt-in, requested with the `display` key:

```php
thinking: ['type' => 'adaptive', 'display' => 'summarized'],
```